**I want to switch off some of Claude's desktop tools and also set `cache_control` on the toolset. Same setting or different ones?**

Different ones. In the beta browser and computer toolsets of the Claude Python and TypeScript SDKs, each individual tool in a toolset is called a member, and `configs` determines which members are enabled. That's where you turn tools off.

`cache_control` belongs in `tool_configs` (`toolConfigs` in TypeScript), which sets fields on the toolset's entry in the request's `tools` list. Both classes accept both options.

A third setting, `file_policy` (`filePolicy` in TypeScript), covers upload roots and download path exposure. It exists only on the browser class, so it has no role in a desktop setup. All three are set at construction and can't be changed afterward.